**Design note: trust between AWS and the Claude API under Workload Identity Federation**

**Approach.** Our Lambda functions, ECS tasks and EKS pods authenticate to the Claude API with Workload Identity Federation (WIF), in which an AWS-signed OIDC identity token is exchanged for access. Tokens come from AWS STS `GetWebIdentityToken`, the recommended path, since it is usable wherever AWS credentials exist, including EC2.

**Alternative considered.** EKS offers a Kubernetes projected-token path with a shorter setup. It works only from within a pod, so it cannot serve the Lambda functions. We chose STS in order to maintain one integration.

**Issuer.** Anthropic needs a federation issuer that identifies the token signer. We register the AWS account's STS issuer URL with `jwks` set to discovery mode, which suits it because the URL publishes a public JWKS key endpoint:

```json
{"name": "aws-sts", "issuer_url": "https://<uuid>.tokens.sts.global.api.aws", "jwks": {"type": "discovery"}}
```

**Rule scope.** Federation rules map tokens to Anthropic service accounts, and each should be as tight as its workload permits. The default is an exact role ARN in `subject_prefix`. A broader value such as `arn:aws:iam::123456789012:role/*` is reserved for the case where multiple IAM roles are meant to land on the same service account. For narrower matching, a Common Expression Language (CEL) `condition` can test the token's `https://sts.amazonaws.com/` claim, whose contents are `aws_account`, `org_id`, `principal_id` and any `request_tags` the caller passed.

**Provisioning.** The resources can be created in the Claude Console wizard, reached through **Connect workload** and the **AWS** tile on `platform.claude.com/keys/workload-identity`. It registers the issuer and creates the service account and rule. The Admin API accepts the same values.